**Restoring the managed Claude Code launcher with `ln -sfn`**

`ln -sfn` rebuilds the symlink at `~/.local/bin/claude` so that Claude Code manages its launcher again on macOS or Linux. The command overwrites any custom launcher script at that path, so copy the script to another folder beforehand if you want to keep it. List the installed versions, substitute one of those numbers for `VERSION`, and finish with `claude doctor` to confirm that the launcher warning has disappeared.

```bash
ls ~/.local/share/claude/versions/
ln -sfn ~/.local/share/claude/versions/VERSION ~/.local/bin/claude
claude doctor
```